**Narrowing a hidden-talent story prompt**

A writer asking Claude for a short story about a hidden talent may want it to stay below 1,000 words, to reveal the talent through a clear action, and to include one or more supporting characters. Writing those three requirements into the prompt gives Claude a defined target. Because they describe the finished story and do not set out a sequence of tasks, they count as output quality guidelines, the term used in Claude Academy's Building with the Claude API course.